Amazon Bedrock supports Claude's structured outputs with stable status, and so does Amazon Bedrock (bedrock-runtime), which is listed as its own entry. The feature is equally stable on Claude Platform on AWS and on the Claude API. Structured outputs let a developer send a JSON schema with a request so that the response from a supported model follows that schema, for example when the answer needs the format of an API response.